**Finding XML errors before rebuilding a .docx in an Agent Skill**

To catch a bad edit to `word/document.xml` before the file is repacked, an Agent Skill on Claude Platform can have Claude run a checking script right after the change:

```bash
python ooxml/scripts/validate.py unpacked_dir/
```

On failure, the instructions say to read the error message carefully, correct the XML and validate once more. Only a passing result permits the rebuild, after which the output document is tested:

```bash
python ooxml/scripts/pack.py unpacked_dir/ output.docx
```

Gating progress on a script this way is the feedback loop pattern for Skills with code.